**My rough word-count math for prompt size keeps feeling shaky. What's the proper way to size a system document before I run it through a Claude model?**

Ask the Claude API itself. It has a token counting endpoint, `POST /v1/messages/count_tokens`, that returns an accurate count of the tokens (the units of text a model processes) in the messages you send it. Put the document's text in a user message and read the number that comes back.

One condition matters: token counts are model-specific. Send the exact model ID you plan to use for the real inference request. If production traffic goes to `claude-opus-5-6`, count against `claude-opus-5-6` too. Avoid substituting OpenAI's `tiktoken` for this step, because its estimates are wrong for Claude.